Hana consults for two publishing companies, each with its own Claude organization. She uses one shell script to remove unused callback addresses. It works for the first client. For the second, the identical request, with the same headers, comes back `404`.

The difference can lie in the organization rather than in her code. Organization webhook endpoints are a beta feature of the Claude API, and Anthropic turns them on for each organization individually. Until that has happened for a given organization, its requests to `DELETE /v1/organizations/webhooks/{webhook_endpoint_id}` return `404`. Having them on for the first client says nothing about the second.

Hana's script already sends the required header `anthropic-beta: webhooks-2026-10-07`, so a missing header is not her problem. Organizations with HIPAA readiness enabled cannot use organization webhook endpoints, which is another condition on where her script can work.